**Defining a Claude tool in Python without writing JSON Schema**

A hand-written Claude API tool definition includes `input_schema`, a JSON Schema object describing the arguments that Claude should pass. For a tool taking one date, it looks like this:

```python
"input_schema": {
    "type": "object",
    "properties": {"date": {"type": "string", "format": "date"}},
    "required": ["date"],
}
```

With the beta tool runner, `client.beta.messages.tool_runner()`, that step can be skipped. The Anthropic Python SDK can derive a schema from a signature such as `def list_calendar_events(date: str) -> str:` and make the function runnable as a tool. The helper responsible is the `@beta_tool` decorator, imported with `from anthropic import beta_tool`.